**Briefing for Engineering Leaders: Anthropic's Advice on Scaling Agentic Coding**

**Subject.** Anthropic's article "How to scale agentic coding across your engineering organization" addresses technical leaders who want to move from isolated experiments to organization-wide adoption. Agentic coding tools, such as Anthropic's Claude Code, understand broad context and handle multi-step tasks, which sets them apart from basic code completion.

**What changes.** Anthropic describes the change in the developer's job as a move away from writing every line and toward guiding implementation. It says that the organizations getting good results put their effort into foundations and do not rush deployment.

**Recommended order.** Anthropic lays out four moves. An organization starts with a focused pilot group, develops internal expertise, builds the infrastructure that supports success, and then expands deliberately. The expansion runs through events like hackathons and through internal champions.

**Fit with current practice.** Claude Code connects to existing development workflows through terminal integration. Anthropic says that teams can bring it into their practices gradually, beginning with specific tasks such as testing or documentation and expanding later to complete feature development.

**Effort and expected return.** Going from pilot to production takes patience and systematic planning, in Anthropic's account. The company says that organizations investing in this foundation tend to see meaningful returns of three kinds: faster development, higher engineer satisfaction, and the capacity to take on projects that were previously difficult. Anthropic states these as tendencies.